`error_code` is the Python SDK attribute that holds the error code, if any, of an error event sent inside a Claude API stream. The latest SDKs for other languages name it `errorCode` (TypeScript), `ErrorCode` (C#), `errorCode().orElse(null)` (Java), `getErrorCode()` (PHP), `ErrorCode()` (Go) and `error_code()` (Rust). Compare it with `"enforced_spend_limit_reached"` or another code; Ruby writes `:enforced_spend_limit_reached`, Go `anthropic.ErrorCodeEnforcedSpendLimitReached`, and Rust `ErrorCode::EnforcedSpendLimitReached`.

```python
client = anthropic.Anthropic()

try:
    with client.messages.stream(
        model="claude-opus-5-6",
        max_tokens=1024,
        messages=[{"role": "user", "content": "Hello, Claude"}],
    ) as stream:
        for text in stream.text_stream:
            print(text, end="", flush=True)
except anthropic.APIStatusError as e:
    if e.error_code == "enforced_spend_limit_reached":
        print(e.api_message)
    else:
        raise
```